Claude's connector dashboard, which shows how a connector published in the Claude connector directory performs across Claude products, is located on the Submissions page. As announced by Anthropic on June 8, 2026, it is in public beta. Using it requires Admin or Owner access on a Team or Enterprise plan. Enterprise Owners can also delegate access by means of a custom role.